Building a dashboard for a hillclimb eval adds a page without replacing the main output. Extra pages exist for content the standard report lacks, which for the lite report can mean a dashboard, a chart or the diff shown on the page. They are written only at the user's request or where a guide calls for them, and a viewer the user already prefers takes precedence. Everything outside the request is reached through a link to the builder's own file, which stays the deliverable and the page for `build-eval` grading sign-off: `report.html`.